**Briefing: `/debug-zoom` in Questions and Answers**

*What is it, and where does it live?*
`/debug-zoom` is a slash workflow, meaning a skill that a user starts with a slash command, in the Zoom plugin for Claude. The plugin is partner-built and sits in the anthropics/knowledge-work-plugins repository on GitHub, where the skill file is `partner-built/zoom-plugin/skills/debug-zoom/SKILL.md`.

*What problem does it address?*
A Zoom integration is broken and the cause is unknown. The skill narrows the trouble to a failure point and sends the user to the Zoom references that fit it. Its stated aim is to do this "without wandering through the entire docs set."

*How is it called?*
The invocation is `/debug-zoom $ARGUMENTS`. The argument hint reads `<symptoms, error, or failing flow>`, so the text after the command can describe what the user sees, quote an error, or name the flow that fails.

*What output does the skill specify?*
Five items make up the response. The most likely failure layer is listed first, followed by ranked hypotheses, targeted fix steps and a verification checklist. Relevant skill links complete the list.

*Which skills does it name as related?*
There are three: `debug-zoom-integration`, `setup-zoom-oauth` and `design-mcp-workflow`.

*What if the skill shows unfamiliar placeholders?*
A note at the top of the skill directs readers to `CONNECTORS.md` when they see unfamiliar placeholders or need to check which tools are connected.